An entry like the one below, with a team and its task, is the kind of item Claude returns when a prompt describes the JSON it wants field by field.

```json
{
  "team": "UX",
  "task": "Create a feature discovery guide or onboarding flow"
}
```

The instruction behind it reads:

```text
Analyze this feedback and output in JSON format with keys: "sentiment" (positive/negative/neutral), "key_issues" (list), and "action_items" (list of dicts with "team" and "task").
```

This prompt pattern, which pairs every key with a type or allowed values, is a form of specifying the output format. If the JSON must match a schema and needs no extra flexibility, Claude Platform's structured outputs is the recommended choice.